**`/remove @Claude` and the Enable Claude Tag in this channel switch**

Claude Tag offers these controls for a Slack channel where Claude shouldn't be. This command removes Claude from the channel:

```
/remove @Claude
```

Turning off the scope's **Enable Claude Tag in this channel** switch stops Claude from responding there even if someone adds it again. Some organizations see a single **Respond in channels** switch on the **Slack** page of Claude Tag settings instead of per-channel switches. In that case an admin removes Claude and adds a blocked channel pattern for the channel's name.